**Q: New to the Datadog API here. To pull the widget queries from a dashboard, I put the dashboard's title in the request path, right?**

No, the path takes the dashboard ID. As the datadog-api skill in Anthropic's claude-tag-plugins repository notes, IDs are short alpha strings like `abc-def-ghi`, and you find them in the dashboard's URL, not in its title.

With the ID, `GET /api/v1/dashboard/{id}` returns the full dashboard JSON, including `widgets[]` with their queries. The list call, `GET /api/v1/dashboard`, gives only lightweight summaries under `dashboards[]`. To create a dashboard, send `POST /api/v1/dashboard` with a body of this shape, where `layout_type` is either `ordered` or `free`:

```
{"title","layout_type":"ordered"|"free","widgets":[...]}
```